Months from now, Diego thinks, a maintainer might rewrite the function he is donating to Anthropic's Terraform provider, or pass it on to others. A backend developer by trade, he asks what exactly he is permitting and whether he could take the permission back.

Section 2 of the Anthropic Terraform project's Individual Contributor License Agreement (CLA) v2.2, "Grant of Copyright License," spells it out. Subject to the agreement's terms, the contributor grants a copyright license to Anthropic, PBC and to recipients of software distributed by Anthropic. The license is perpetual, worldwide, non-exclusive, no-charge, royalty-free and irrevocable, so Diego cannot withdraw it. It allows six acts: to reproduce, prepare derivative works of, publicly display, publicly perform, sublicense and distribute the contributions and such derivative works. A rewrite of his function falls under preparing derivative works.